**The "limit reached, resets at" message in Claude Code**

When Claude Code reports "limit reached, resets at *time*", the user has exhausted a usage pool that is included in their organization's plan and refreshes on a rolling window. The time in the message says when the pool resets. This is what running out looks like for someone signed in with a Claude Enterprise seat, whether they authenticated through Claude Desktop or ran `/login` in the terminal. Token counts are generally something such users can ignore before a limit arrives.